**code.claude.com/docs and the Claude Code champion kit**

The full Claude Code documentation lives at code.claude.com/docs, and it is the place to verify version-specific details from the Claude Code champion kit, the guide for engineers who help their teams adopt the tool. The check is needed because Claude Code is updated frequently. Do it before distributing the kit's material internally, for example before pinning the quick-reference sheet in a team channel or forwarding the kit to a colleague.